**Widening, filtering or turning off community skill suggestions**

A user who wants no community skill suggestions can set new skill notifications to "None", which switches them off. One who wants to see any match can choose "All". Left at its default, "Matching practice profile", the setting filters suggestions by the user's profile. The option lives in `~/.claude/plugins/config/claude-for-legal/legal-builder-hub/CLAUDE.md`, the configuration file of the legal-builder-hub plugin in Anthropic's claude-for-legal repository, and the skill it governs is related-skills-surfacer.